**Narrowing a Claude Code history search to a session or project**

Limiting a prompt history search to the current session or the current project is possible in Claude Code's fullscreen rendering, where `Ctrl+R` brings up a search dialog. Inside it, the scope key is `Ctrl+S`, which rotates among this session, this project, and all projects. Filter by typing, browse with `Up` and `Down`, and check the preview pane for the beginning of the highlighted entry. To put that entry into the prompt input, press `Tab` or `Enter`; to close without choosing, press `Esc`.